On her first Monday after the district's rollout, Renata, a technology director, had a list of changes to make for her teachers' Claude accounts and no idea how many different screens she would need. She half expected a cut-down education edition with few controls.

A Claude for Teachers organization set up by a US K-12 school or district is a free Claude Enterprise organization, and it includes the standard Enterprise admin controls. Every one of them lives in a single place, Organization settings. From there Renata can manage members and their roles, require the district's single sign-on (SSO), provision members through SCIM, verify domains and block personal accounts on them, pick connectors, set a default model and organization-wide instructions, and track usage. For more detail on these controls, the Admin management collection in the Claude Help Center holds the full set of admin articles.